A game studio's localization bot has finished a long translation job, and the developer has two things outstanding: the original `translate_strings` call (`toolu_01`), answered earlier as still running, and the model's later request to pause (`toolu_02`). He isn't sure which one gets the output.

Under async tools on the Claude Messages API, here with `claude-opus-5-6`, both are addressed in one message. The call to the wait tool (`wait_20261101`) gets an ordinary `tool_result` in the next `user` message. The translation is a late result, a further block for the earlier call, placed in that same message:

```json
{
  "role": "user",
  "content": [
    { "type": "tool_result", "tool_use_id": "toolu_02", "content": "A result arrived." },
    { "type": "tool_result", "tool_use_id": "toolu_01", "content": "Job loc-9 finished: 1,240 strings translated." }
  ]
}
```

The answer to `wait` can't be a running result, so `status: "running"` never goes on `toolu_02`, even if other work continues.